**My MCP server has no OAuth, only a bearer token. Can I still hook it up to Claude, and is that limited to Enterprise?**

You can, and it isn't Enterprise-only. Request headers are available on Free, Pro, Max, Ultra, Team, and Enterprise plans.

When a Model Context Protocol (MCP) server authenticates with an API key, bearer token, or other fixed credential instead of OAuth, add that credential as a request header in Claude's **Add custom connector** dialog. Claude stores each header value securely and sends it on every request to your server. It doesn't show the value again after you save, so you can't read the token back from the connector later.